A chief operating officer has to decide which teams should use an AI model and for what. He would like to see how one company split the work among developers, marketers and the people who look after customers.

HubSpot's Claude case study gives each of the three groups a different use. Engineering uses Claude Code for development work, connecting it to HubSpot's infrastructure through the Model Context Protocol (MCP), which links Claude directly to HubSpot's existing services and internal systems. Marketing relies on Claude projects and artifacts to centralize campaign context and create content faster. Customer success managers use Claude for two tasks: preparing for customer conversations and generating personalized follow-ups. Claude thus supports multiple teams across HubSpot's organization.